# Worked example: reading Claude Code setting changes in the Compliance API

An engineer wants to see which Claude Code settings a teammate changed. The Claude Compliance API lists personal setting changes under one activity type, so the request filters on it:

```
GET /v1/compliance/activities?activity_types[]=claude_user_settings_updated
```

Suppose the `updates` arrays in the response contain these two entries:

```json
[
  {
    "type": "claude_code_pr_steward_enabled",
    "previous_value": null,
    "current_value": true
  },
  {
    "type": "claude_code_pr_steward_instructions"
  }
]
```

**First entry.** PR Steward is the setting that lets Claude look after a user's pull requests, and this entry tracks the user's own choice with optional boolean-or-null values. The teammate turned it on. The null `previous_value` does not mean that it was off before. It means the teammate had never saved a setting, so the organization's setting applied until this change. A missing `previous_value` reads the same way.

**Second entry.** The teammate also edited their own instructions for PR Steward. The entry is complete as shown, because the values are omitted and only `type` is returned. The engineer learns that an edit happened but cannot recover the old or new text from it. Entries of type `conversation_preferences` (the user's conversation preferences) and `cowork_global_instructions` (the Cowork global instructions) behave identically.

**A related entry to watch for.** If the array also held a `ClaudeCodeWorkflowsEnabled` object, it would mean that the Claude Code Workflows setting for cloud sessions was changed for this user.

A page can hold fewer than `limit` activities while `has_more` is `true`, so the engineer keeps paging until `has_more` is `false`.